**A bash command and a final report in the same response**

Suppose a subagent's response holds two tool calls, one filing its report and one running a shell command. Anthropic's orchestration mode example for the Claude API (Python) still executes the command, then hands back the report's input as indented JSON and skips any additional request. Had the response contained no report, all tool outputs would travel together in one user message, as blocks shaped like the one below. The tool that triggers the early return is `report_findings`, and its input is serialized by `json.dumps(block.input, indent=2)`.

```python
{
    "type": "tool_result",
    "tool_use_id": block.id,
    "content": output,
    "is_error": is_error,
}
```